# Troubleshooting `modelOverrides` in Claude Code

`modelOverrides` is the Claude Code setting that maps Anthropic model IDs to provider-specific IDs. These entries cover cases where the mapping seems not to work.

**An entry has no effect.** Look at the key. It must be an Anthropic model ID spelled as in the Models overview, including the exact date suffix when the ID is dated. Unknown keys are ignored.

**The `/model` picker uses the mapping, but `--model` does not.** Check the Claude Code version. Before v2.1.200, an ID passed with `--model`, `ANTHROPIC_MODEL`, or an `ANTHROPIC_DEFAULT_*_MODEL` variable went to the provider as-is. From that version on, overrides apply to those IDs too.

**A user or project override is skipped on v2.1.200 or later.** The organization may have set the `availableModels` allowlist in managed settings. In that case only managed `modelOverrides` apply to an Anthropic model ID supplied by `--model` or those variables. An ID that the managed list excludes is never resolved through `modelOverrides`, whichever settings source defines the entry.

**Mantle receives a raw Anthropic ID.** Amazon Bedrock, Google Cloud's Agent Platform, and Mantle get a provider-specific ID for an unmapped Anthropic ID only when they support that version, and Mantle supports a subset. Add an entry that covers the ID.

**The line `[claude-code:unrecognized_model]` appears.** To silence this diagnostic for an ID such as a gateway alias, add an entry with that ID as the value. For an alias named `team-opus`:

```json
{
  "modelOverrides": {
    "claude-opus-4-7": "team-opus"
  }
}
```